**Keeping GitHub sessions read-only in Claude Desktop**

Read-only GitHub sessions take deliberate configuration when the local GitHub connector in Claude Desktop on third-party inference uses a client ID. On the tool side, `readOnly` in the `managedMcpServers` entry drops the write tools, and a restrictive `toolPolicy` locks approvals per tool. On the credential side, a narrower `scope` list or a minimally permitted GitHub App reduces the power of the token. The care is needed because the token can, by default, both read and write any repository within the user's reach, which is the effect of the `repo` OAuth scope.